**Design note: image input for a Claude product on Google Cloud**

*Context.* A catalog tool shows product photos to Claude and asks for descriptions. The photos are already hosted online, and part of the work is planned as a Claude Managed Agents session. Google Cloud has two Claude offerings with similar names, and their support for vision (image input) differs.

*Option A: Claude Models on Google Cloud (Google managed).* Vision is offered for all models through the Messages API. The only accepted image source is base64, which means the encoded image is embedded in the request body. The tool would need to download and encode every hosted photo, and it would have to keep requests under a size limit lower than the Claude API's.

*Option B: Claude Models on Google Cloud (Anthropic managed).* No base64-only restriction applies. Vision is available for all models in the Messages API and also in Managed Agents, the same coverage found on the Claude API and Claude Platform on AWS.

*Decision.* Option B. It lets the tool point to hosted photos with the `url` source type, and it supports images in the planned agent sessions. Claude's vision capability is always on in both Managed Agents and the Messages API, so the design needs no step to activate it.

*One dependency.* URL sources rely on the organization setting **Allow images and PDFs by URL** on the Capabilities page of the Claude Console. It is on by default, and an admin can turn it off on this platform.